**Q: How long do Claude Managed Agents transcripts stick around? Is there any setup where zero data retention applies?**

A transcript persists until you delete it. Sessions in Claude Managed Agents (beta) are stateful resources, so finishing the work doesn't remove the record. If you want a transcript gone, deleting it is a step you take yourself.

As for zero data retention (ZDR), Managed Agents is not eligible. Exactly one exception exists: self-hosted Managed Agents under Legacy ZDR. Both conditions belong to that exception, so the deployment has to be self-hosted and the arrangement has to be Legacy ZDR. Any other Managed Agents setup falls outside ZDR.